**Q: I'm planning to use Claude through Amazon Bedrock and I'm new to all this. Does Anthropic have a structured course, and what ground does it cover?**

Yes. Claude Academy offers a course called "Claude with Amazon Bedrock". It opens with a course introduction containing an overview of Claude models, then runs through eight modules in this order:

1. Working with the API
2. Prompt evaluations
3. Prompt engineering
4. Tool use
5. Retrieval Augmented Generation
6. Features of Claude
7. Model Context Protocol
8. Agents

A final assessment comes after the Agents module. The outline therefore starts with API basics such as making a request and reaches agent topics, including Claude Code and Computer Use, near the end.